Fallback credit on Claude Platform is redeemed through a credit token. A refusal has this token under certain conditions, and a retry has matching requirements it must meet. The reference topic Fallback credit redemption states when a refusal has a credit token, what a retry must match, and how each mode and each platform handles redemption.